**The 100,000-token line for Claude Haiku 5.5**

Claude Haiku 5.5 has a pricing threshold on the Messages API at 100,000 prompt tokens. A request whose prompt goes past it is billed at 5 times the price for all of its tokens, including output. Tokens read from or written to the prompt cache are part of the count. To stay below the line, compact a long conversation between tasks, before the prompt grows that large.